**How to export a reporting pack from Claude for Government Analytics**

These steps use the **Download** menu, which is available outside the beta **Breakdown** tab of the Analytics page.

1. Select the view and the time window first, because exports follow both.
2. Open **Download** and choose **All** for a ZIP archive of the current view containing one CSV file per table. Every other menu entry downloads a single table.
3. Open `export_info.csv` from the archive. It records when the export was made, the organization, the view, the window with its date range, and the time zone of the dates. The time zone is worth noting, as the **Overview** tab shows times in your browser's zone.
4. Take usage totals for the window from the **Summary** file. These figures are compiled from the metering that also enforces users' spend limits. Treat its credit figures differently: they are the account's latest values no matter which window you chose.
5. If you can see the credit panel, the menu offers two more files with date ranges of their own. **Credit top-ups** lists credits added to the account. **Credit burndown** lists the account's daily spend for the last 30 days, or for 90 days when the **90 days** window is selected.
6. Use the top users file for per-person data. It repeats the **Top users** table, up to 100 people, and adds each user's ID and account status.

For a list longer than 100 users, turn to the **Breakdown** tab or the Analytics API. The API is also the route when a script needs usage and estimated cost.